Suppose a program prints an optional number from a Claude API response and should stay silent when no number came back. Comparing the field with `0` is unreliable in the Anthropic Go SDK, since a missing property, a `null` and a value that failed to unmarshal all leave the zero value behind (`0` for an integer, `""` for a string). The check belongs on the property's metadata, found under the response struct's `JSON` field. Its `.Valid()` method returns true only for data that is present, non-`null` and successfully unmarshaled.

```go
// res is a response struct with an int field named Age (illustrative)
if res.JSON.Age.Valid() {
	fmt.Println(res.Age)
}
```